**Claude apps gateway sign-in: account confirmation, `/status` and `/logout`**

Claude apps gateway sign-in gained the signed-in account in Claude Code 2.1.275 (September 17, 2026). When the gateway named the account, the user confirmed it before the credential was saved, and `/status` displayed it. The confirmation depended on the gateway supplying the name. That release also updated `/logout` for these sign-ins so that it ended the session on the gateway too, provided the gateway advertises token revocation.